A background worker at an online retailer keeps a queue of resources to fetch from the Compliance API on Claude Platform. Any failed item goes to the back of the line, and a handful have been circling for days, each returning 404.

Requeuing is usually the wrong reaction to a 404 Not Found from the Compliance API. If the error message names a resource, the most likely explanation is that the resource was deleted or never existed. The worker should drop that item from its queue.

"Usually" matters here, because some Compliance API 404 responses are exceptions that mean something else. The removal rule applies to the ordinary case in which the message names the resource. The retailer's worker can log the message and the `request-id` header for other 404s so that a person can review them before anything is discarded.